A developer of a home-repair quoting tool runs the `ant` CLI worker and searches in vain for a way to change how often the agent's customer notes are saved, or whether removed notes disappear for good.

In self-hosted sandboxes for Claude Managed Agents (beta), the `ant` CLI worker always runs with the default memory settings. Tuning requires `EnvironmentWorker` from the Python, TypeScript or Go SDK, which has two options for memory stores. `memory_sync_interval` sets the shortest gap between syncs, and `memory_sync_deletions` decides whether local deletions carry over to the store.

Both are passed wherever the worker is constructed, including inside a webhook handler. In Python, with `client` an `AsyncAnthropic` instance:

```python
worker = EnvironmentWorker(
    client,
    environment_id=environment_id,
    environment_key=environment_key,
    workdir="/workspace",
    memory_sync_interval=10,  # seconds
    memory_sync_deletions="log_only",
)
```

The `/workspace` directory has to exist before the worker starts.